A backend engineer at a logistics firm is writing a thin HTTP wrapper that posts messages to Claude agent sessions. He wants to know which Anthropic-specific headers his wrapper should let callers set.

For the Send Events endpoint of Managed Agents (beta) on the Claude API, `POST /v1/sessions/{session_id}/events`, there are three, and each one is optional:

- `anthropic-version`, a string, such as `2026-10-21`.
- `anthropic-beta`, an array of beta names, such as `managed-agents-2026-04-01`.
- `anthropic-workspace-id`, a string. A call through Claude Platform on AWS can pass it as shown below.

```bash
-H 'anthropic-version: 2026-10-21' \
-H 'anthropic-beta: managed-agents-2026-04-01' \
-H "anthropic-workspace-id: $ANTHROPIC_AWS_WORKSPACE_ID"
```

His wrapper therefore models the version and the workspace id as optional strings, and the beta header as an optional list of names.